**Sending a `redacted` block back to a session returns 400**

*My client copies content blocks from a Claude Managed Agents stream into new events. One was `{"type": "redacted"}` and the send failed. I assumed anything the server emits can be echoed back?*

That assumption doesn't hold for this block type. In Managed Agents (beta), a `redacted` block is what your client sees in place of advice from a redacted advisor model; the advisor is the model that the primary thread consults mid-turn. Clients can't send such blocks themselves, and any event containing one is rejected with a 400. Leave `redacted` blocks out of the events you send. The agent doesn't need your client to relay them, since it reads the full advice server-side.